**The deploy-rollout triage reference in Anthropic's On-Call Kit**

The On-Call Kit (GitHub repository anthropics/oncall-kit) puts Claude in a team's incident channel, where it investigates alerts and posts a first-pass diagnosis for a human to act on. Among its files is `skills/triage/references/deploy-rollout.md`, a deep worked example of what a triage reference looks like after a quarter of incidents. Everything in it, including incident numbers such as INC-142, is fictional content from the kit's webshop-CI universe and is meant to be replaced. A team's own reference starts thinner and grows by pull request as entries in `lessons.md` graduate into it.

The file opens with five symptoms that belong to this class of incident. A deploy may sit "in progress" far past its usual window. Error rate or latency may move right after a rollout. The deploys feed may go quiet while changes are clearly landing, or deploys may stop without anyone being told. A manual config fix may vanish within hours, as if the config "reverted itself". Finally, a rollout ramp may misbehave, with the canary looking fine while the full ramp does not, or with the ramp stalled between steps.

Five first checks follow, run in order and abandoned as soon as the timeline explains the symptom: build the timeline, check the deploy pipeline's own health, see what the receiver sees, check whether automation removed a manual fix, and read one failure in full.

The timeline comes first. It lists everything that changed in the 2 hours before onset, drawn from the `deploys` feed and the `flags` change history: deploys, flag ramps, config template changes and infra rollouts. The reference calls the onset minute the most discriminating fact of the incident and says to pin it from metrics before reading any thread.